**`client.messages.batches.retrieve` inside a 60-second loop**

`client.messages.batches.retrieve` takes a batch `id` and returns the Message Batch, which makes it the core of a polling loop in the Anthropic Python SDK. The loop below exits when `processing_status` equals `"ended"` and otherwise sleeps 60 seconds before asking again. Take the `id` from the response that created the batch, or from listing batches.

```python
import time

import anthropic

client = anthropic.Anthropic()
MESSAGE_BATCH_ID = "msgbatch_01HkcTjaV5uDC8jWR4ZsDV8d"

while True:
    message_batch = client.messages.batches.retrieve(MESSAGE_BATCH_ID)
    if message_batch.processing_status == "ended":
        break
    time.sleep(60)
```